**A nightly cleanup that keeps asking permission**

A lab manager schedules a Cowork task to clear old export files from one of the task's own folders. Every run shows a prompt before deleting, and he is tired of answering it. His institute uses a third-party (3P) deployment of Claude Desktop.

For 3P deployments, Claude Desktop v5.1231.0 (2026-11-10) added "Allow for 30 days" to the prompt shown before a scheduled Cowork task deletes files in one of its own folders. After he picks it, later runs can delete in that folder without asking.

Administrators control the period with `mcpScheduledTaskApprovalLifetimeDays`, which sets the number of days. A value of `0` turns the option off, so the choice won't be available to him if his administrator set that.